# Troubleshooting: which MCP group owns this problem?

Reports about Model Context Protocol (MCP) servers sometimes reach the wrong group. The entries below show whether a problem belongs to the MCP Registry Working Group, which maintains the official catalog and API for publicly available MCP servers.

**Symptom: `registry.modelcontextprotocol.io` is not responding.**
Owner: the Registry Working Group. That address is the hosted official registry, and the group handles its operation, reliability, and evolution. Uptime, monitoring, and incident response are part of the job.

**Symptom: authentication fails during publishing, a namespace's ownership is in question, or an entry should be flagged.**
Owner: the Registry Working Group, under its publishing and trust work. That area takes in the authentication flows (GitHub OAuth, GitHub OIDC, and DNS/HTTP verification), namespace ownership, moderation tooling, and community-driven flagging.

**Symptom: the Server Card format or its discovery mechanism seems flawed.**
Owner: the Server Card Working Group. Server Card is a format kept as a coherent subset of `server.json`, the registry's format for describing servers. The Registry Working Group's part is coordinating on `server.json` alignment. Its charter says that the registry will expose Server Cards together with local package-related metadata for published entries, but exposing them does not transfer ownership of the format.

**Symptom: the MCP protocol specification is unclear about runtime behavior.**
Owner: the Core Maintainers and other working groups. Any runtime-related aspect of the protocol specification is out of scope for the Registry Working Group.